**Q: If I hook my checking account up to Claude's Personal Finance, it can pay my bills or shift money into savings for me, right?**

No. Personal Finance in Claude has read-only access, and it can't move, manage, or invest your money. A transfer to savings or a bill payment is outside what it does.

What it does offer is a way to securely connect your bank and card accounts and then ask Claude about your money in your own words. You might ask "Where did my money go this month?" or "So what's left before payday?" and get an answer drawn from the accounts you connected, without opening each banking app and doing the math yourself. Any action on the money itself stays with you.